**Mythos with adaptive thinking on Claude Platform on AWS?**

*I figured Claude Platform on AWS mirrors the Claude API's model list. Can I plan on a Mythos model with adaptive thinking there?*

The lists differ: no Claude Mythos model is listed for adaptive thinking on Claude Platform on AWS. The feature, in which Claude determines per request whether to think and for how long, is available there in both the Messages API and Managed Agents, on the same models for each:

- Claude Fable 5.2, Fable 5.1, and Fable 5
- Claude Opus 5.6, Opus 5.5, Opus 5, Opus 4.8, Opus 4.7, and Opus 4.6
- Claude Sonnet 5.6, Sonnet 5.5, Sonnet 5, and Sonnet 4.6
- Claude Haiku 5.5